**Porting from the Claude API to Google Cloud: which model stays behind?**

A developer who moves an asynchronously summarizing application from the Claude API to Claude Models on Google Cloud (Google managed), or to Microsoft Foundry (hosted on Anthropic), finds 17 of the 18 models still listed for background compaction (async compaction, a Messages API beta). One model does not carry over, because its support for the feature is exclusive to the Claude API. That model is Claude Mythos Preview.